The back end of a language-exchange coaching app gets a signed token from the company's identity provider to prove who it is. Comparing values, the developer notices that the token's issuer URL ends in a slash while the registered one doesn't, and that the audience lists two entries.

Both need fixing. Claude Platform OAuth (beta) authenticates apps with a variation of `private_key_jwt` (RFC 7523), using a JWT called the client assertion. The identity provider issues and signs it, not the app. Its `iss` is the provider's issuer URL exactly as registered through Workload Identity Federation. Its `aud` is exactly one value, the audience configured in the app's settings. Neither the client ID nor the full URL of the endpoint being called belongs there. `auth.claude.com` checks the assertion against the keys registered for that issuer and against the app's settings.